Server-executed tools in the Claude API come with their own loop, run inside Anthropic's infrastructure. Within it, the model searches, reads the results, determines whether to search again and iterates until it has what it needs, without the application participating. One request may therefore trigger several web searches or code executions before a response returns. The loop has an iteration limit, and reaching it mid-task yields `stop_reason: "pause_turn"`.